A developer advocate has written a new helper for users of Anthropic's C# SDK (anthropics/anthropic-sdk-csharp) and wants to include a small sample program showing it in use.

That fits the repository's CLAUDE.md, which notes that new user-facing helpers usually come with an example. Example projects target `net8.0` and should read credentials from the environment. Her project also needs adding to `examples/Anthropic.Examples.sln`, for two reasons: `./scripts/build` compiles the examples through that solution, and `./scripts/lint` fails if a project under `examples/` is missing from it.

User documentation lives outside this repository, with CONTRIBUTING.md giving details, so she should note in the pull request what needs documenting.